Conciseness counts for 15 points in the rubric that the claude-md-improver skill, from the CLAUDE.md Management plugin, uses to audit CLAUDE.md files. Dense, valuable content takes the full 15: it has no filler or obvious information, each line adds value, and nothing is redundant with code comments. Mostly concise content with some padding receives 10, content that is verbose in places receives 5, and a file that is mostly filler or restates obvious code receives 0.